The `enabled` setting on `web_fetch` and `web_search` switches those two web tools on or off in the agent toolset of Claude Managed Agents (beta). Set it to true only when the job, as it was described, needs the web. A general-purpose or open-ended job does not meet that test, so both tools stay off for it. When you build such an agent for someone else, tell them how to switch the tools on: change `enabled` to true on the tool concerned.